# Two engineers discuss a fintech prototype built by Claude Opus 4.8

**Priya:** I asked Claude Opus 4.8 for an invoicing screen and got something that looks like a hotel website. Did we misconfigure it?

**Tomas:** No, that is its default house style: an off-white or warm cream background near `#F4F1EA`, display type in a serif such as Playfair, Fraunces or Georgia, italic word-accents, and a terracotta/amber accent. It shows up in web UIs and in slide decks. Hospitality, editorial and portfolio briefs wear it well. Fintech is a poor fit, and so are dashboards, dev tools, healthcare and enterprise apps.

**Priya:** Then I'll add "don't use cream."

**Tomas:** The default is persistent. With a generic line like that one, or "make it clean and minimal," Claude Opus 4.8 tends to settle on a different fixed palette. You probably won't get variety.

**Priya:** We used to rely on `temperature` for variety.

**Tomas:** On Claude Opus 4.8, ask for proposals first. The directions differ meaningfully from run to run:

```text
Before building, propose 4 distinct visual directions tailored to this brief (each as: bg hex / accent hex / typeface — one-line rationale). Ask the user to pick one, then implement only that direction.
```

**Priya:** Should I also paste in the long snippet from the frontend-design skill?

**Tomas:** Anthropic recommended that lengthier snippet for earlier models, to steer them away from the generic patterns that users call "AI slop." Claude Opus 4.8 needs less frontend design prompting than those models did, and more minimal guidance is enough for it to produce distinctive, creative front ends.